Requests from a Google Cloud project can be refused while Enterprise Frontier Safeguards (EFS, beta) is being set up, which is why a platform offering EFS to its end customers shouldn't use a project with production traffic. Two other checks come before the link is made. Is the project used by another Anthropic organization of yours? If so, consult your Anthropic account team. Are you signed in to the intended organization? This matters because a project linked in Anthropic's Verification Portal can't be unlinked on your own.